`page.add_highlight_annot(inst)` is the PyMuPDF call that marks a passage cited by the Claude API's citations feature. Open the PDF, search the cited page for the quoted text, and add one annotation per match. Setting the stroke color to `(1, 1, 0)` makes it yellow, and `update()` follows. Saving and closing finish the job. In this Python code from the Claude Cookbook's Citations notebook, which uses `claude-sonnet-5-5`, `page_num` is the 0-based cited page and `text_to_find` is the cleaned `cited_text`.

```python
import fitz  # PyMuPDF

doc = fitz.open(pdf_path)
page = doc[page_num]
text_instances = page.search_for(text_to_find.strip())
for inst in text_instances:
    highlight = page.add_highlight_annot(inst)
    highlight.set_colors({"stroke": (1, 1, 0)})
    highlight.update()
doc.save(output_pdf_path)
doc.close()
```